**Q: I'm skeptical. If skill-creator runs my test cases from inside my Claude Code conversation, won't the chat history contaminate them? And how do I see why a case failed?**

The skill-creator plugin isolates the runs. It spawns one subagent per test case, so every run begins with a clean context, and it records the token count and duration of each. Grading comes next: the plugin checks each assertion against the output and writes a pass or a fail, together with the evidence, to `grading.json`. Open that file when you want to know which assertion failed and what the verdict was based on.